**Q: I lead a design system, and tweaking one button at a time isn't my problem. Does the Playground plugin's design template suggest anything at the scale of a whole page or system?**

It does. Among the example topics in the playground skill's design-playground template (anthropics/claude-plugins-official), four work at that level. The layout builder deals with sidebar width, content max-width, header height and grid. The typography scale covers base size, ratio and line heights across h1-body-caption. The color palette generator starts from a primary hue and derives secondary, accent and surface colors from it. Dashboard density uses one slider running from airy to compact, which scales everything proportionally. Any of these can be made as a single-file HTML playground with controls, a live preview and a copyable prompt.